Reconciling a month of invoices takes a Ruby bookkeeping agent many tool calls, and the developer wants the history condensed whenever it reaches 100,000 input tokens. In the Ruby SDK for Claude API version `2026-10-21`, the tool runner gets this from server-side compaction, a beta feature that summarizes the conversation inside the API without an extra client request. It takes the place of the removed `compaction_control:` option.

```ruby
# Before
runner = client.beta.messages.tool_runner(
  # ...
  compaction_control: {enabled: true, context_token_threshold: 100_000}
)

# After
runner = client.beta.messages.tool_runner(
  # ...
  betas: ["compact-2026-01-12"],
  context_management: {
    edits: [{type: :compact_20260112, trigger: {type: :input_tokens, value: 100_000}}]
  }
)
```

The `betas:` entry enables the feature, and the `:compact_20260112` edit sets when it fires. The trigger `value` must be 50,000 tokens or more.